A weather-data company uses Claude Models on Google Cloud (Anthropic managed) and wants organization events in its internal status tool. The developer's setup notes, borrowed from a friend on Claude Enterprise, begin with creating a key in claude.ai.

Those notes don't apply. For this platform, the Compliance API works as follows:

1. With the `roles/claude.admin` IAM role, open the Claude Console from the Google Cloud console.
2. Turn on the **Compliance API** toggle on the **Compliance** page.
3. Read the Activity Feed using Google Cloud credentials. Send requests to the base URL without the workspace, with this path appended:

```
/v1/compliance/activities
```

No Compliance Access Key or Admin API key is created. The developer's status tool authenticates with Google Cloud credentials, and she makes sure its base URL is the form that omits the workspace.